A genealogist has Claude in Chrome, the browser extension, working through hundreds of archive pages. She is tired of approval requests and wants to switch them off entirely. The mode that does this is "Skip all approvals" (Skip, formerly "Act without asking"), chosen from the drop-down menu on the chat input in the side panel or Claude Desktop.

In Skip, Claude doesn't pause to ask, and nothing checks its actions automatically. The exception is a connector tool set to "Always ask," which Claude is built to ask about, though a scheduled task may finish without it. She should pick Skip only if she completely trusts every action, connector, file and app involved. If she has doubts, "Automatically approve" shows fewer prompts than "Manually approve" and still reviews each action for safety. Claude in Chrome is available on Pro, Max, Ultra, Team and Enterprise plans.